# Questions and Answers: Changing Resource Lists in MCP TypeScript SDK v1

The answers below reflect the Node/TypeScript guide in the mcp-builder skill of Anthropic's anthropics/skills repository. It covers v1 of the SDK (`@modelcontextprotocol/sdk`) and is meant only for projects that already depend on v1.

**What is a resource, and how is one declared?**
A resource exposes data for URI-based access. The guide's example passes two arguments to `server.registerResource()`: a config object and an async handler that receives the URI. The config looks like this, with a template as its `uri`:

```typescript
{
  uri: "file://documents/{name}",
  name: "Document Resource",
  description: "Access documents by name",
  mimeType: "text/plain"
}
```

**How does a server list what is currently available?**
It supplies an async callback to `server.registerResourceList()`. The callback returns an object with a `resources` array, and each entry has a `uri`, `name`, `mimeType` and `description`:

```typescript
server.registerResourceList(async () => {
  const documents = await getAvailableDocuments();
  return {
    resources: documents.map(doc => ({
      uri: `file://documents/${doc.name}`,
      name: doc.name,
      mimeType: "text/plain",
      description: doc.description
    }))
  };
});
```

**How are clients told that resources changed?**
The server calls `server.notification()` with a `method` naming the change:

```typescript
server.notification({
  method: "notifications/resources/list_changed"
});
```

**Does a similar notification exist for tools?**
Yes. When the tools list changes, the method is `notifications/tools/list_changed`.

**How often should notifications be sent?**
Rarely. The guide's wording is: "Use notifications sparingly - only when server capabilities genuinely change."